Any `null` check written for API key workspaces on Admin API version `2023-06-01` lumps together Default Workspace keys and all-workspaces keys, and it can't be ported to `2026-10-21` by renaming a field. In Anthropic's newer list, retrieve and update responses, Default Workspace keys carry a real workspace ID like any other workspace key, whereas all-workspaces keys carry `{"type": "organization"}` and no workspace ID. Filtering the list by `workspace_id` still works the old way. Both kinds of value are found under `scope`, with the ID at `scope.workspace_id`.